Before offering data from an MCP server for people to attach in Claude Code or the Claude app, decide whether every person who can connect to that server may view it. If not, either make the function check who is asking or leave the data out. Once that is settled, write a Python function that returns the data, such as an agenda, and give it an address on the preceding line. In the MCP Python SDK, that line is `@mcp.resource()`, for example `@mcp.resource("agenda://spring-workshop", mime_type="text/markdown")`.